Reusing a single JSON output schema does not always keep Claude structured outputs requests clear of compilation errors (the 429 `rate_limit_error` or a 529 returned before Claude runs). Certain requests are more prone to them regardless, and sending those requests more slowly is the advised response. The affected groups are requests in a workspace that has a customer-managed encryption key, requests from an organization with HIPAA readiness enabled, and requests on Amazon Bedrock or Claude Models on Google Cloud (Google managed).